A food delivery service already runs the link from claude.ai to its menu server in one Kubernetes cluster and is adding a second. The engineer is about to generate another signing authority and book time with an Owner to register it.

Neither step may be needed. Under the "Your own CA" option of a Claude Enterprise MCP tunnel, an existing certificate authority (CA) can be reused, which is how several clusters share one. Three conditions apply: you created the CA for this option, it is active on the tunnel, and the setup component hasn't refused it.

When they hold, skip creating a CA and skip adding it to the tunnel. Take the existing `ca.crt` and `ca.key`, set `caSecret: tunnel-ca` under `certificates` in `values.yaml`, and create the `tunnel-ca` Secret from those files. Delete the working copy of `ca.key` afterward.